**First time using `resolveSettings()` from the TypeScript Agent SDK. What's the minimum I have to pass, and which folder does it look at?**

Nothing is required. The function takes one options object, every field in it is optional, and the object itself can be omitted. The `cwd` field names the directory that project and local Claude Code settings are resolved relative to, and it defaults to `process.cwd()`.

```typescript
import { resolveSettings } from "@anthropic-ai/claude-agent-sdk";

const here = await resolveSettings();
const elsewhere = await resolveSettings({ cwd: "/path/to/project" });
```

The first call uses the process's current working directory, and the second inspects a different project. Keep in mind that `resolveSettings()` is alpha with an API that may change, and that its snapshot can differ from what a live `query()` session applies.